A steering committee reading a plan from the code-modernization plugin first learns the starting point, the destination and the reason for moving now, all in a single paragraph. It then sees the end state as a Mermaid C4 Container diagram, with each service, data store and integration named, and a table showing which target component(s) every legacy component becomes. These are sections 1 and 2, Objective and Target Architecture, of the Modernization Brief produced by the `modernize-brief` command.